**If Anthropic adds a new `enforcement_status` value to Claude API user profiles, should my code assume the customer is fine or banned?**

Neither. Treat it as `restricted`. The enforcement fields report the restrictions and bans Anthropic has open on a user profile, and Anthropic can add values to them. Each field has its own fallback for a value you don't recognize:

| Field | Fallback |
| --- | --- |
| `enforcement_status` | `restricted` |
| `enforcement_actions[].type` | `restriction` |
| `enforcement_actions[].reason` | `unspecified` |
| `enforcement_actions[].action` | `null` |

In Python, for a status string you read from a response:

```python
if status not in ("unrestricted", "restricted", "banned"):
    status = "restricted"
```